**Pathmode tools with intent in their names**

Pathmode, a Claude marketplace plugin that connects AI agents to a product team's Intent Layer, lists 22 tools. Eleven of them contain the word intent in their names:

```
get_current_intent
list_intents
get_intent
get_intent_relations
search_intents
analyze_intent_graph
create_intent
update_intent
update_intent_status
intent_save
intent_export
```

Two of these names, `intent_save` and `intent_export`, begin with the word, while the other nine place it after a verb.